**Briefing: the What If the Refiner Built This plugin**

What If the Refiner Built This is a plugin listed on the Claude marketplace, at claude.com/marketplace/plugins/what-if-the-refiner-built-this. Its author is Lex from SigmaStudioz. The package holds a single skill, which shares the plugin's name in hyphenated form: what-if-the-refiner-built-this.

**Purpose.** The listing states the aim as follows: "Make something that already works quicker, clearer and harder to get wrong for the person who uses it." The starting material is a thing that already functions, and the improvement is judged from the side of its user.

**Review on request.** When someone asks to have the Refiner take a look, the plugin is described as giving a "plain-verdict review."

**Elements of the approach.** The author's description names five:

1. The clunky path is priced against the better option, using the requester's own numbers.
2. The number of steps goes down, with a sensible default and clear feedback.
3. Every old check is either kept or dropped, and its record decides which.
4. Scattered tools are folded into one.
5. A short trial is run with the real user.

These points are the marketplace listing's own account of what the plugin does. The page carries an "Add to Claude" link, and its "What's included" list labels the one entry as a skill.